**How an invite request presents its API key**

When a request asks the Claude API to invite someone to an organization, it has to carry a credential. Anthropic's example for POST `/v1/organizations/invites`, the Create Invite endpoint, passes the API key as a bearer token in the `Authorization` header.

```bash
curl https://api.anthropic.com/v1/organizations/invites \
    -H 'Content-Type: application/json' \
    -H 'anthropic-version: 2026-10-21' \
    -H "Authorization: Bearer $ANTHROPIC_API_KEY" \
    -d '{"email": "user@example.com", "role": "user"}'
```

A key that sends a non-empty `rbac_group_ids` array must carry the `write:rbac_groups` scope, and that array is accepted only for a Claude Enterprise organization with RBAC groups.